A DNS lookup comes before any settings change when the proxy of a Claude Enterprise MCP tunnel refuses an MCP server's address. Substitute your server's hostname in this command and run it on the proxy's host, or from a cluster pod if you installed with Helm:

```bash
dig +short docs-mcp.example.corp
```

A legitimate result justifies allowing another address range, and any other result does not. The check itself remains enabled either way. This procedure answers the proxy log message `IP validation failed`.